**A colleague says agent loops burn through Claude's task budget quickly because the conversation gets re-uploaded every step. True?**

That's a misreading of what is measured. A task budget (beta on the Claude API, header `task-budgets-2026-03-13`) is an advisory token allowance for one agentic loop, and it counts what Claude sees: thinking, tool calls, tool results and text. The size of the request body is not the measure. Your client does resend the conversation each time, so the payload keeps growing, but the countdown falls only by what is new, meaning the tokens Claude generates and content it hasn't seen before. This is also why a client-side token count can differ from the budget Claude is tracking.